# Practice problems: predict what Claude Sonnet 5.6 does

Each problem describes code that was written for Claude Sonnet 5.5 and now targets Claude Sonnet 5.6 through the Claude API.

**Problem 1.** A Go service ran with thinking off on Claude Sonnet 5.5. Which configuration should replace that, and must the service send a thinking setting?

*Answer.* The replacement is adaptive thinking at `low` effort. No thinking setting is required, because omitting the field selects adaptive thinking. The field is `Thinking` in Go and C#, and `thinking` elsewhere. Sending `thinking: {"type": "adaptive"}` is the explicit alternative.

**Problem 2.** A tutoring app rewrites its system prompt on every turn to include the student's current score. It also returns the model's earlier thinking blocks with the history. The app worked on Claude Sonnet 5.5. What should its developers expect?

*Answer.* They should expect a 400 error that says the block is "bound to a different conversation". For each thinking block that is sent back, the API checks that the system prompt, tools, and messages preceding it have stayed the same. By default, Claude Sonnet 5.6 rejects a Messages API request that fails the check. Success on Claude Sonnet 5.5 proves little, since the same request might pass there, and code should be inspected for edits to earlier turns ahead of the switch.

**Problem 3.** An agent uses the advisor tool, which is in beta. The team upgrades the main model to Claude Sonnet 5.6 and leaves Claude Sonnet 5.5 in place as the advisor. Is the pairing valid?

*Answer.* It is not, and the request returns a 400 error. The advisor has to be changed to a supported model, and Claude Sonnet 5.6 itself is one.